Every notification reaching a podcast-transcription service fails its signature check, although the secret is correct and the headers are present. The service uses Claude Managed Agents with a Flask backend, and the handler parses the request with `.get_json()`, turns the result back into a string, and verifies that string.

The round trip is the cause. A Managed Agents webhook, the POST Anthropic sends when a resource changes state, is HMAC-signed, and the MAC (the signature's check value) depends on the exact bytes. Frameworks that re-serialize JSON, such as Flask `.get_json()` or Express `.json()`, change the bytes and break the MAC.

The beta SDK method `client.beta.webhooks.unwrap()` must be given the raw request body. In Python with Flask, that is `request.get_data(as_text=True)`:

```python
event = client.beta.webhooks.unwrap(
    request.get_data(as_text=True),
    headers=dict(request.headers),
)
```

Separate parsing is unnecessary, since `unwrap()` returns the parsed event.